**An internal wiki page from April says Claude Managed Agents vaults never refresh credentials in the background. Still accurate?**

That page is out of date for one credential type. On May 6, 2026, Claude Managed Agents added support for background refresh of vault credentials of type `mcp_oauth`. A vault holds the credentials an agent authenticates with, and `mcp_oauth` is the OAuth credential type for MCP servers. The announcement named only `mcp_oauth`, so update the wiki with that scope and don't extend the statement to other credential types. Anthropic's "Authenticate with vaults" guide covers the feature.